An SDK maintainer named Wei has just raised an actively exploited vulnerability in `#security-disclosures` on the Model Context Protocol (MCP) Discord. Wanting to save time, he starts composing an email to the Linux Foundation, and the outside researcher who found the bug offers to send one too.

Neither email should go out. In an escalation under the EU Cyber Resilience Act (CRA), the Core Maintainer or Lead Maintainer who was notified contacts the Linux Foundation CRA steward at steward@linuxfoundation.org and works with the steward from then on, so that the project speaks to the steward with one voice. Other maintainers, such as Wei, do not contact the steward directly, and he goes on fixing the problem. Reporters, such as the researcher, must use a private advisory on the affected repository.